# Exercise set: predicting tool inputs with and without strict mode

These exercises use the Claude API, the Python SDK and `claude-opus-5-6`. Strict tool use is the feature that holds Claude's tool inputs to a tool's JSON Schema.

```python
import anthropic

client = anthropic.Anthropic()

weather_tool = {
    "name": "get_weather",
    "description": "Get the current weather in a given location",
    "strict": True,
    "input_schema": {
        "type": "object",
        "properties": {
            "location": {"type": "string"},
            "unit": {"type": "string", "enum": ["celsius", "fahrenheit"]},
        },
        "required": ["location"],
        "additionalProperties": False,
    },
}

response = client.messages.create(
    model="claude-opus-5-6",
    max_tokens=1024,
    messages=[{"role": "user", "content": "What's the weather like in San Francisco?"}],
    tools=[weather_tool],
)
```

**Exercise 1.** The response stops with reason `tool_use`. Can `unit` be `"kelvin"`?

*Answer:* No. With that stop reason the input strictly follows `input_schema`, whose enum permits only `"celsius"` and `"fahrenheit"`.

**Exercise 2.** Delete the `"strict": True` line. What risks appear?

*Answer:* Claude might omit a required field, which here is `location`, or send a value of an incompatible type. Such inputs can break the function behind the tool and cause runtime errors, which is the reason dependable agents need schema conformance guaranteed.

**Exercise 3.** A separate booking tool needs `passengers: int` for a party of two. Give possible values in each mode.

*Answer:* In non-strict mode the call might contain the word `"two"` or the string `"2"`. With `strict: true`, it contains the number: `passengers: 2`.

**Exercise 4.** A teammate wants to paste in an elaborate schema from another project. Is any JSON Schema acceptable?

*Answer:* No. The format is standard JSON Schema, but strict tools support a subset of it, so the schema has to be checked against the limitations.